A user who is about to install a tool found on the web, or who wants to connect an app to their agent, is in a situation that one KitScout skill is meant for. So is a user asking which tool, MCP server, Agent Skill or Claude Code plugin suits a given product or task. In KitScout, a plugin listed on the Claude Marketplace, the skill for these three cases is find-agent-tools.